To take a user from nothing to a working skill, an author can write instructions in the order download, install, enable, test. Downloading means a ZIP from Releases or a clone, shown with a placeholder address as `git clone https://github.com/yourcompany/skills`. Installing happens in Claude.ai under Settings > skills, where "Upload skill" accepts the zipped folder. Enabling requires the skill's toggle on and a connected MCP server, and testing is a request to Claude to perform a task with the service. This sequence is the installation guide template from Anthropic's "The Complete Guide to Building Skills for Claude."